After Emeka's network team added an IPv6 record for the company's Claude sign-in server, developers' `/login` in Claude Code began to fail:

```
Every address for gateway host <host> must be inside its declared network <block>, and it also resolves to <ip>
```

The server is a Claude apps gateway, and the company lists its address range in the `gatewayInternalNetworks` managed setting, because its internal network uses public IPv4 space. Under a declared block, every record for the gateway's name must fall inside that one IPv4 block. The rule covers private and IPv6 addresses too, so an IPv6 record on a dual-stack name or a record for a second site breaks it.

Emeka can publish only records inside the block for the gateway name on developer machines, or serve a separate internal-only name.